An agent upgrading a library in a Go ticket-scanning service for concert venues hits a 404 from `sum.golang.org`. The library lives on `github.com`, and the older version caused no such error, which puzzles the developer.

A likely cause in a `limited` Claude Managed Agents (beta) sandbox is a dependency. The new release may pull in a module whose host is outside Anthropic's list of well-known public hosts, which includes `github.com`, `golang.org` and `k8s.io`. For any such module, direct or indirect, `sum.golang.org` returns a 404 error, so Go cannot add it to `go.sum`. For the same modules, `proxy.golang.org` returns only versions it has already cached.

Versions already recorded in `go.sum` need no checksum lookup, so they never trigger this 404. If the new dependency's version is cached, setting `GONOSUMDB` for its host skips the lookup. That skips verification, so it is for trusted hosts only.